Tomasz returns from a week of hiking to find that his nightly documentation refresh has stopped producing updates. His GitHub link had expired the day he left.

The refresh is a Claude Code cloud scheduled task, formerly called a routine, which is in research preview. Such tasks clone repositories through the user's GitHub connection. When a run is due and that connection is missing or expired, the task skips runs until GitHub is reconnected, for up to 72 hours. Reconnecting inside that window is enough: the task resumes on its own.

Tomasz was away longer. After 72 hours without a connection the task turns off, so he has two steps to take. First he reconnects GitHub, and then he turns the task back on with the on/off switch at the top of its detail page. Reconnecting alone does not restart a task that has already turned off.